`cc_entrypoint` holds the name of the Claude Code app in use. Claude Code 2.1.346 added it to `metadata.user_id` in requests that go through an LLM gateway. Users who don't want it included can leave it out with this setting:

```
CLAUDE_CODE_ATTRIBUTION_HEADER=0
```

The addition is described for gateway requests, and the value `0` is what omits it.